Discovery interviews and prototype sessions answer different questions for a founder. Interviews come first and establish that the problem is real; a prototype, a functional sample of the idea, then invites potential users to engage with the proposed solution. Watching real users react to something they can touch reveals things that a dozen problem-solution discovery interviews could not, according to the argument made in the Idea stage chapter of Anthropic's Founder's Playbook.